The managing partner of a market research agency is the owner of its Claude organization. Her analysts are tired of pasting survey exports into chats and want Claude to work with Databricks directly. A Databricks workspace admin has already turned on Managed MCP Servers on the workspace Previews page, and the workspace doesn't restrict incoming IP addresses.

As owner, she adds a Databricks connector to Claude this way:

1. Go to Organization settings > Connectors.
2. Click "Add" (or "Add connector") and choose the custom option. If "Web" and "Desktop" appear, select "Web".
3. Enter the integration URL for the Databricks workspace.
4. Name the integration.
5. Follow any prompts to finish.

The Functions Server, AI Search Server, and Genie Agent Server are each added separately, so she repeats these steps for each one. Her analysts then connect each connector themselves.